The SDK major version is what fixes the Claude API version for code that uses one of Anthropic's SDKs. Requests carry the API version that was current at the time that major version came out. Adopting `2026-10-21` therefore means installing the first release that uses it, for example 2.0.0 of the Python `anthropic` package or 13.0.0 of the C# `Anthropic` package. One exception applies: calls on Amazon Bedrock to a model numbered 4.6 or lower stay on the SDK version in use today, because Bedrock offers `2026-10-21` only for Claude 4.7 and later models.